**Q: Two problems with Claude Code self-hosted runners on Kubernetes: pods get killed mid-drain, and some sessions die with `Out of memory. The kernel killed`. Fixes?**

Each has its own fix in your deployment of self-hosted environments, which are in public beta on Team and Enterprise plans.

For pods killed while draining, raise `terminationGracePeriodSeconds`. You don't have to guess the number, because the runner logs a value at startup. Set the grace period to at least that value.

For a session that fails with `Out of memory. The kernel killed`, give the runner more memory.